A junior developer at a logistics company is building the URL to fetch one historical record of what an agent saved. His notes list several IDs with different prefixes, and he is unsure which of them belong in the path.

Retrieve a Memory Version, a beta Claude API endpoint on Amazon Bedrock, needs two path parameters, both strings:

- `memory_store_id` is the ID of the memory store that holds the version. It has the form `memstore_...`.
- `memory_version_id` is the ID of the memory version to retrieve, meaning one entry in a memory's change history. It has the form `memver_...`.

The memory's own ID, such as `mem_011CZkZ9X2dpNyB6YbtxvB6e`, is not part of the path. A filled-in request line looks like this:

```
GET /anthropic/v1/memory_stores/memstore_01Wf3kQ8tZxB2mVr7HcJ4aNd/memory_versions/memver_011CZkZBJq5dWxk9fVLNcPht
```

The store ID comes first, and the version ID ends the path.